**Q: Linked billing beta header: what's the value, and does every call need it?**

The value is `user-profiles-billing-2026-10-01`, and it isn't needed on every call. Linked billing, the Claude Platform OAuth feature through which a customer's Claude organization pays for your app's usage, is in beta on the Claude API. The header requirement is tied to one field: only requests that send `billing_policy` have to carry it.

A request that includes `billing_policy` should therefore include `user-profiles-billing-2026-10-01` as its beta header, while a request without that field doesn't need this header. If your back end builds requests in a shared helper, a simple approach is to add the header in the same branch of code that adds `billing_policy`.